A permission rule written to cover all Bash commands reaches one more feature as of Claude Code 2.1.319. Under a deny rule of that kind, the feature is refused outright. Under an ask rule, the user gets the permission prompt, and it cannot be skipped any longer by an allow on Monitor, by bypass mode or by auto mode. The feature now bound by such a rule is the WebSocket watch in Monitor.